**`tool_use_result` and MCP results (TypeScript Agent SDK)**

In the TypeScript Agent SDK, `tool_use_result` is where to look for an MCP (Model Context Protocol) tool result that carries `structuredContent` or resource links in addition to its ordinary output. The ordinary output, typed as `McpOutput` and returned as a string or an array of content blocks depending on the server, sits in the `content` member of `tool_use_result` for such a result. MCP tools are the ones whose names take the form `mcp__<server>__<tool>`.